**Sharing Claude chats outside a Team or Enterprise organization**

*On my personal account I used to make public links to Claude chats all the time. My company moved me to its Team plan, and I want to show a chat to a freelance designer we work with. Same process, right?*

Not quite. Public chat sharing isn't available to Claude users on Team or Enterprise plans. The default on those plans limits sharing to other members of your own organization, so a freelancer who isn't a member falls outside it. There is a route for your case, though: an admin can allow users to invite specific people from outside the organization. Ask your admin whether that is permitted, and if it is, invite the designer to the chat.